A stored cursor anchors the production backfill loop for the Compliance API Activity Feed, which pages toward older activities on Anthropic's endpoint. With no stored value, the first request omits `after_id` and starts from the beginning.

```text
cursor = stored_cursor
loop:
  if cursor is not null:
    page = GET /v1/compliance/activities?after_id={cursor}&limit=100
  else:
    page = GET /v1/compliance/activities?limit=100
  store(page.data)
  if page.last_id is not null:
    cursor = page.last_id
  if not page.has_more: break
persist(cursor)
```

Iteration ends when `has_more` is `false`, and the final `last_id` is persisted only after every page it covers is stored.